A business-school student writing a case on factory downtime wants an example where one tiny failure halts an entire line. TAMKO Building Products' plant in Columbus, Kansas, is one. The plant makes the polyester mat that reinforces TAMKO's high-end roofing shingles. It melts polyester pellets, pushes the melt out as thousands of fine filaments, and lays those filaments into a sheet. A single broken filament forces the line to stop and restart. In his interview with Anthropic, TAMKO CEO David Humphreys said the line ran as many as 130 restarts a day in the winter of 2023 to 2024, and he called it the most persistent problem in that plant's history. It was also the case he named when asked when he knew AI was going to work.